Running one Claude Code session in fullscreen rendering is possible even when an earlier startup crash would have pushed it into the classic renderer. Such a session doesn't add to the tally of failed starts either, whatever happens to it. The way to get this behavior from the research preview renderer is to launch the CLI with the environment variable `CLAUDE_CODE_NO_FLICKER` set to `1`:

```bash
CLAUDE_CODE_NO_FLICKER=1 claude
```